Before shipping graded pruning schedules in a vineyard management app, an engineer goes through a release checklist. One line reads "add whatever request header turns on the grading loop", and no such header appears anywhere in the code.

Nothing is missing. The grading loop is the outcomes feature of Claude Managed Agents, in which an agent revises its work until a rubric is met. It runs under the `managed-agents-2026-04-01` beta header, and the SDK adds that header automatically to all `client.beta.sessions.*` calls. Outcomes have no header of their own.

```python
client.beta.sessions.events.send(
    session_id=session.id,
    events=[{
        "type": "user.define_outcome",
        "description": "Draft the winter pruning schedule by block",
        "rubric": {"type": "text", "content": RUBRIC_MD},
    }],
)
```

This Python call goes through `client.beta.sessions`, so it is complete as written and the checklist line can be removed.